Finished floor-load reports from a warehouse-design tool reach customers through the Files API on self-hosted Claude Managed Agents 0.20.0. The developer has to redeploy an older release and wonders whether last week's reports will still be downloadable.

They won't be, because the old release can't serve those outputs. Anything needed has to be fetched first. With 0.20.0 still running, the developer works through this order:

1. Stop giving the agents work.
2. Let the sessions finish.
3. Download the outputs that are needed.
4. Have the clients stop sending the `self-hosted-files-2026-12-09` beta.

The last step is separate from saving the files. The old release can refuse that beta, so the design tool's clients must drop it even when every report is already downloaded.